**Q: I assumed that running tools in my own self-hosted sandbox makes Claude Managed Agents qualify for zero data retention. Is that right?**

It isn't. Claude Managed Agents (beta) with self-hosted sandboxes is not eligible for zero data retention (ZDR). A self-hosted sandbox relocates the agent's tool execution to your infrastructure, but Anthropic still runs the agent. The one stated exception to ZDR ineligibility is self-hosted Managed Agents under Legacy ZDR. Self-hosted Managed Agents is the arrangement where the whole service, and not only the sandboxes, runs on your infrastructure.

Keep in mind that Managed Agents sessions are stateful resources. A session's transcript persists until you delete it.